An administrator who wants to see whether active users are trending up, or which skills and connectors people lean on most in Claude Cowork, has two places to look. One is the claude.ai admin dashboard. The other, for organizations on the Enterprise plan only, is the Analytics API. Between them they cover both the broad adoption picture and the tool-level detail.